Sumble is a plugin listed in the Claude marketplace on claude.com. Its listing carries the tagline "Deep research any account's teams, tech, and people" and says that users can research any company directly from Claude. The listing's own summary of this work covers the technologies an organization uses, the people who work there and the roles it is hiring for.